At a logistics firm, Darnell is turning a Zoom Team Chat app into a chatbot for warehouse supervisors. His code needs a value identifying which bot to target, and he has looked for it among the app's credentials without success. The partner-built Zoom plugin in Anthropic's knowledge-work-plugins repository covers this in its Team Chat environment variable reference. The key is `ZOOM_BOT_JID`, the target bot identifier, and it is needed for chatbot flows.

Unlike the client ID and client secret, which are under App Credentials in Zoom Marketplace, this value is found in the Team Chat app/chatbot configuration after setup. Darnell therefore finishes setting up the chatbot first, then copies the identifier into his `.env` file:

```
ZOOM_BOT_JID=
```